# The Anthropic SDK for Java: What It Is and What It Needs

Java applications reach the Claude API through the Anthropic SDK for Java. An SDK, or software development kit, is a library that a program adds as a dependency so that it can call a service through classes and methods in its own language. With this one, a Java program builds a request object, passes it to a client and receives a Java object in return.

The runtime requirement is Java 8 or later. A project on Java 8 already meets it, as does any project on a newer release. A project on a version older than 8 falls below the minimum.

Distribution happens through Maven Central, the public repository of Java libraries. A library there is identified by a group ID and an artifact ID. For this SDK the group ID is `com.anthropic` and the artifact ID is `anthropic-java`. Written together with a version number, the coordinates look like this:

```
com.anthropic:anthropic-java:3.27.0
```

Licensing has a main rule and two exceptions. The project is licensed under the Apache License, Version 2.0. It was previously under the MIT License, and two kinds of material keep that earlier license: versions released before the change, and third-party contributions that were merged before the change. A team recording the license of its dependencies therefore needs to know whether its version of `anthropic-java` was released before or after the switch, and should note that some third-party contributions remain MIT-licensed in either case.